The `/v1/messages` endpoint used with a `web_search` tool is the case covered by the data handling status of Claude's web search. That status is eligible for HIPAA readiness and eligible for zero data retention (ZDR), with ZDR restrictions applying to Covered Models. Real-time search results are returned in the API response. One exception depends on the tool version: `web_search_20260209` and later use dynamic filtering (code-based filtering of results), so by default they are not eligible for Legacy ZDR, EFS ZDR or HIPAA readiness.